Counsel for a software vendor has received a letter from a customer claiming the contract was broken. He keeps both an internal log and a fact timeline for the matter and is unsure where the letter belongs or how important to mark it.

The /chronology skill of the litigation-legal plugin, in Anthropic's anthropics/claude-for-legal repository on GitHub, gives a matching illustration: a counterparty sends a breach notice on March 14. That event goes in `chronology.md`, the advocacy-facing timeline of facts, tagged 🟡 because it establishes the counterparty's knowledge. In the skill's scheme, 🟡 means Relevant, between 🔴 Key and ⚪ Background. The notice also goes in `history.md`, counsel's running log, if the intake referenced it. In the in-house `--matter` mode the two files stay separate, but this is a case where one event can appear in both.